Why does an application keep sending the same Claude API version by default? The Anthropic client SDK it depends on has one default API version per major version. A developer who wants the application on a new API version, such as `2026-10-21`, gets there through a major-version upgrade of that client SDK.